`file_upload`, `read_console` and `read_network` are member tools (individual actions) of the Claude API's browser toolset that stay disabled until a request turns them on. The switch is the `configs` map on the `browser_toolset_20260801` entry in `tools`. Enable a member only when two conditions hold: your executor, the code that performs Claude's browser actions, implements it, and the task needs it.

```json
{
  "type": "browser_toolset_20260801",
  "configs": {"read_console": {"enabled": true}}
}
```